**The `@builtin` suffix in `pluginConfigs`**

`@builtin` is the suffix on the ID of a Claude Code built-in plugin. Built-in plugins keep their options under `pluginConfigs`, the same settings key that other plugins use. One example is the **Project instructions** setting, which controls whether Claude Code reads `AGENTS.md` files. Its plugin ID is `cc-plugin-agents-md@builtin`, and the option is found at this path:

```
pluginConfigs["cc-plugin-agents-md@builtin"].options.instructionFiles
```